**Getting a finished TypeScript MCP server to connect to a host**

Writing the code for the Model Context Protocol (MCP) weather server is not enough for Claude for Desktop or another host to connect to it. What the host starts is `build/index.js`, run with `node`, for example `node /ABSOLUTE/PATH/TO/PARENT/FOLDER/weather/build/index.js`. That file is the built form of the TypeScript project. The command that must be run once the server code is complete, before any connection is attempted, is `npm run build`.